A skill synced from claude.ai is one that Claude Code gets from your claude.ai account. Its command name, the text you type after `/` to invoke it, is the skill's name on that account. An account skill called `deploy` is therefore invoked in Claude Code as `/deploy`. The condition is that the name is free: `/deploy` refers to the synced skill while no other command uses that name.